**Context usage keys that may be missing in Python**

Code that looks for `systemTools`, `systemPromptSections` or `deferredBuiltinTools` in a Python Agent SDK context usage result will find nothing, because the response leaves them out even though the type declares them. Message tokens by type are under `messageBreakdown`, and skill usage with its frontmatter breakdown is under `skills`. Those two, along with `autoCompactThreshold`, `slashCommands` and `apiUsage`, are optional keys of `ContextUsageResponse`, so read them defensively.

```python
# usage is the result of ClaudeSDKClient.get_context_usage()
breakdown = usage.get("messageBreakdown")
skills = usage.get("skills")
threshold = usage.get("autoCompactThreshold")
```